**Q: I'm new to this. Can Claude handle the people side of an event with Blackthorn Forge MCP, like guests, presenters and the companies paying for it?**

It can. Blackthorn Forge MCP, the MCP server that lets Claude operate Blackthorn Events in Salesforce, has two groups of tools for this. For attendees and registrations, Claude can create, update, look up and manage records. For speakers and sponsors, Claude can create and update records that are tied to your events. Blackthorn's listing therefore names four actions for attendee and registration records and two for speaker and sponsor records. All of them run live against your Salesforce org.